**I've run enterprise tool rollouts for years, and my first question is always control. With monday's Claude-powered workspace, what material does the AI work from, and who sets its limits?**

monday's Claude Marketplace listing says the AI runs on the customer's own material and names four kinds: docs, boards, meetings and data. The limits belong to the customer as well. In the listing's words, "you decide what AI can access, sign off on, and spend." That covers three separate decisions: which information the AI can reach, what it is allowed to approve, and how much it can spend. These are claims made in the listing, which states the controls at this general level without describing the settings behind them.